**Must a Claude Tag `import` block stay in the repo forever?**

*A maintainer wonders:* There's an `import` block for our Claude Tag Slack channel sitting in the config. What order do I finish things in, and when can it go?

*Answer:* It's temporary. With the block in place, run:

```bash
terraform plan -generate-config-out=channel.tf
```

Terraform creates a resource block in `channel.tf` filled with the channel's stored settings. Read through those generated settings, then run `terraform apply`. Once the apply is done, you can delete the `import` block.

The sequence is identical when you import a Slack workspace. Anthropic's Terraform provider manages these settings through the Claude Tag API, which is in beta and open only to Claude Enterprise organizations.